A telecom's network-diagnostics agents run on a self-hosted Claude Managed Agents server, and the company keeps secrets in Vault Enterprise. That installation uses an internal certificate authority, a per-team namespace, and a key-value engine at the path `kv`.

With `secret_store.type: hashicorp_vault`, the server stores vault credentials in HashiCorp Vault. It requires `secret_store.address` (`CMA_SECRET_STORE__ADDRESS`), the Vault server's `https://` URL. Three optional settings describe the rest of this installation:

- `secret_store.mount` is the path of the KV version 2 secrets engine and defaults to `secret`.
- `secret_store.namespace` is the Vault Enterprise namespace containing the mount and the login method.
- `secret_store.ca_cert_file` points to a PEM file with the certificate authority that signed Vault's certificate.

```yaml
secret_store:
  type: hashicorp_vault
  prefix: diagnostics/
  address: https://vault.example.com
  namespace: netops
  mount: kv
  ca_cert_file: /etc/cma/vault-ca.pem
  token_file: /run/vault/token
```

The `token_file` line supplies the one login method that the server also needs.